**Review instructions** and **Use as is** are the two ways to accept the instructions of a project imported into Claude Desktop on Claude for Government. **Review instructions** lets you edit the instructions and save them, while **Use as is** accepts them unchanged. The project's page shows a notice that its instructions came from an import, and Claude doesn't follow them until you accept them. Claude Desktop versions earlier than 1.25927.0 behave differently: they follow imported instructions straight away.